**Selected objects in Claude Docs: images, videos, and charts**

An image, video, or chart in Claude Docs becomes selected as one object when the arrow keys move the cursor onto it. With the object selected, Cmd+F6 (Ctrl+F6 on Windows) moves to its buttons, and Escape goes back to the text. Be careful about typing in this state, because typing while an object is selected replaces it. Cmd+Z on a Mac or Ctrl+Z on Windows brings the object back.